An agent does not have to choose between acting on every task unchecked and acting on none. A middle design has it flag particular situations and wait for a person's approval, which suits decisions that call for human judgment even where autonomy is otherwise valuable. Anthropic recommends this approach under the phrase "Keep humans in the loop where it matters" in its article "Building AI agents for startups".